**Security review is asking what knobs we get if we leave data in Anthropic's own storage. Is there anything, or is the default all there is?**

There are two, and both come from Enterprise Data Controls on Claude Platform. For Anthropic-managed storage, where Anthropic keeps encrypted copies of a workspace's prompts and responses, you can use a customer-managed key, which you hold in your own key management service. You can also turn off Anthropic Human Review. Each of these options can turn on Access Transparency. Tell your reviewers that such a workspace still isn't on Enterprise Frontier Safeguards (EFS), the beta Zero Data Retention offering for eligible organizations. EFS requires a bucket that you own.